A developer at a recipe-planning startup has just created an OAuth app in the Claude Console so that cooks can log in with their Claude accounts. She can sign in herself, but her designer cannot get through. Nothing is broken. A new app for Sign in with Claude, which is in beta, starts in testing, and during testing only the app's test users can sign in. She got in because whoever creates the app is a test user from the start. Colleagues have to be added like anyone else.

To let the designer in, she opens the app's **Settings** tab and finds **Test users**. She enters the email address of his Claude account, clicks **Add**, and repeats that for each teammate who needs access. She then clicks **Save changes**. The list holds up to 10 people.